**Design note: which log answers which question when CMEK and Access Transparency are both on**

An organization on Claude Platform that uses customer-managed encryption keys (CMEK) together with Access Transparency has several records available. Each has a different job.

*Cloud KMS audit log.* CloudTrail, Cloud Audit Logs, or Azure Monitor records Anthropic's use of the customer's key. It cannot serve as a count of reads. Keys are cached for short periods during operation, so one human read does not necessarily leave its own decryption entry. Its role in the design is independent confirmation of key usage patterns.

*Access Transparency feed.* This is the per-access record. Human views of covered content by Anthropic personnel arrive as `anthropic_access` events in the Compliance API Activity Feed. With CMEK, safety preservation of content outside the customer's key emits a separate `cmek_preserve` event on that same feed.

*Transparency log (beta).* To establish that the Access Transparency record has not been altered, verify the organization's transparency log. It is an append-only, signed record of Access Transparency events, and it comes with inclusion and consistency proofs that the customer checks on its own infrastructure.

The resulting assignments are:

| Question | Record to consult |
| --- | --- |
| Which accesses occurred? | Access Transparency feed |
| How is the key being used? | KMS audit log |
| Is the event record unaltered? | Transparency log (beta) |

CMEK is not a prerequisite for Access Transparency. The two are linked in one direction worth planning for: attaching a key can turn Access Transparency on.